**Uninstalling the Claude app from a Slack workspace**

A conference has ended, and Omar, the Slack admin, is winding down its workspace. He wants Claude gone along with what Anthropic stored about its work there.

For Claude Tag, uninstalling the Claude app from the workspace does this. Claude stops responding, and the Claude-side data is deleted the same as when an Owner disconnects the workspace, including sessions and transcripts, memory, and channel routines. The uninstall also deletes the app's installation credential, the token used to read and post in that workspace. Bundles, which belong to the organization, stay, and so do routines members set up in one-to-one direct messages. What Claude posted in Slack has to be deleted in Slack.

The exception is Enterprise Grid. If the Grid is connected to Claude and an org-wide installation also includes the workspace, the data might not be deleted and Claude keeps responding.